The variable `ANTHROPIC_API_KEY`, along with `ANTHROPIC_AUTH_TOKEN`, holds rank 2 in the order that the Anthropic SDK follows to resolve a credential. Only a constructor argument ranks higher. Either variable overrides Workload Identity Federation (WIF), the Claude Platform feature that exchanges an identity provider's JWT for a short-lived Anthropic token. A workload moving from API keys to WIF therefore has to unset both, and unsetting means removing them, since an empty value can still occupy the slot.

```bash
unset ANTHROPIC_API_KEY
unset ANTHROPIC_AUTH_TOKEN
```